How should an agent's definition, or a vault or deployment, be tracked in version control on Claude Platform? The recommended answer is to hold these resources as files and manage them with Anthropic's command-line tool. That recommendation applies equally to memory stores, skills and environments. The tool is the `ant` CLI, and the command in it that does this work is `ant apply`.